**How to make a slow custom tool async on the Claude Messages API**

Async tools let Claude continue a conversation while your application runs a tool that takes minutes. They work on Claude Opus 4.8 and newer models, such as `claude-opus-5-6`, and need no beta header of their own.

**1. Leave the custom tool's definition alone.** It keeps its `name`, `description` and `input_schema`. There is no async flag to set.

**2. Add the wait tool to `tools`.** Claude calls this tool when it has nothing else to do or say until a result arrives. Its entry has only a type and a name:

```json
"tools": [
  {
    "name": "run_tests",
    "description": "Run the test suite of one package. A run takes minutes.",
    "input_schema": { "type": "object", "properties": { "package": { "type": "string" } }, "required": ["package"] }
  },
  { "type": "wait_20261101", "name": "wait" }
]
```

**3. Answer the slow call immediately.** When Claude calls `run_tests`, start the job and reply in a `user` message with a `tool_result` block whose `status` is `"running"`:

```json
{ "type": "tool_result", "tool_use_id": "toolu_01", "content": "Started job 12. The tests are still running.", "status": "running" }
```

This block is what makes the call async.

**4. Recognize the wait call.** It arrives as a normal `tool_use` block named `wait`, for example with an empty input, and it can follow text in the same assistant message:

```json
{ "role": "assistant", "content": [
  { "type": "text", "text": "The tests are running." },
  { "type": "tool_use", "id": "toolu_02", "name": "wait", "input": {} }
] }
```

Leave that call unanswered until the tests finish. The waiting happens in your application, with no request open.